**Q: `connector_tool` vs `connector_scope` in RBAC permission rows: which actions go with which?**

They use different vocabularies. In results from the Claude API's List RBAC Role Permissions endpoint (beta, Claude Enterprise organizations only), a row whose `resource.type` is `connector_tool` carries a tool-access action, which is either `use` or `always_allow`. A row whose `resource.type` is `connector_scope` carries the scope action, `grant`. That action means the role may receive the named OAuth scope when tokens are minted for the connector. So read `connector_tool` rows as being about access to tools, and read `connector_scope` rows as being about which OAuth scope can be included when the connector's tokens are issued.